**Which of the memory tools can actually change what's stored? I'm setting up an agent with Managed Agents on Amazon Bedrock and want to know what's safe.**

Four of the seven tools in the memory toolset (`memory_toolset_20261030`) write: `memory_write`, `memory_str_replace`, `memory_append` and `memory_delete`. The remaining three, `memory_list`, `memory_read` and `memory_search`, read.

In the Managed Agents beta on Amazon Bedrock, a thread is offered a memory tool only when its own agent's entry enables that tool and the session has a `memory_store` resource. A writing tool has one more condition: a store must be attached `read_write`. An entry that holds only `type` enables all seven tools with `always_allow`, so use `configs` to switch one off:

```json
{
  "type": "memory_toolset_20261030",
  "configs": [
    {"name": "memory_delete", "enabled": false}
  ]
}
```